A subtitle quality checker sends entire seasons of TV dialogue to Claude Haiku 5.5. Most prompts are about 60,000 tokens, but some long series reach 140,000, and those jobs cost more than the developer's flat per-token formula predicts.

Claude Haiku 5.5 is the exception in long-context pricing on the Claude API: prompts over 100,000 tokens cost more on that model. On other Claude models, long-context requests are billed at standard pricing.

The formula needs a branch for Claude Haiku 5.5 at the 100,000-token mark. The developer can call the token counting API to estimate each prompt before sending it and see which side of the mark it falls on. For the 140,000-token jobs, the options are to split the season into prompts below the threshold, accept the higher price, or compare the cost on another Claude model's standard pricing.